A procurement manager at a manufacturing company has heard that some customers get a record whenever Anthropic staff read their stored Claude content. His company reaches Claude through Claude Platform on AWS, and he needs to know whether that route qualifies and whom to ask.

The record comes from Access Transparency, an Anthropic feature that logs an event when Anthropic personnel read retained Claude Messages API and Claude Code content. Anthropic makes it available to eligible customers on two platforms: the Claude API and Claude Platform on AWS. His company's platform is therefore one of the two named, although eligibility remains a condition.

His next step is to contact the company's Anthropic account representative, who can set up a request for Access Transparency.